Order of steps matters when reconfiguring a custom tool that your own worker serves for Claude Managed Agents. In a self-hosted environment (`config.type: "self_hosted"`), the tool is executed through an Anthropic SDK running on your side. Bring that SDK up to a newer version as step one. Step two is the configuration change itself, namely setting the custom tool to `always_ask` or `auto`.